A starter rubric is a Markdown string of criteria for a Claude Managed Agents (beta) outcome, the deliverable set by a `user.define_outcome` event. It is a first draft, and its criteria are meant to be tuned to the job. This TypeScript version for a competitor-pricing report has five criteria and is passed as `rubric: { type: "text", content: STARTER_RUBRIC }`:

```typescript
const STARTER_RUBRIC = `# Report rubric - starter, tune the criteria
- Output is a single \`report.md\` in /mnt/session/outputs/
- Every claim cites a source URL
- Includes a summary table with one row per competitor
- Prices are current as of the run date and each row says where it was read from
- No placeholder text, TODOs, or empty sections remain
`;
```